An insurance claims summarizer built on Claude Sonnet 5.5 misses details in complicated files. The engineer has started sketching a router that brings in a second, stronger model for the difficult ones.

Cheaper experiments come first on Claude Platform: tune one model before adding another. Step one is an effort sweep, which means running the same tasks on the current model at each effort level and recording score and spend. Most workloads end there, because one of the settings turns out to be adequate.

If the sweep still shows a quality gap, step two is to price the stronger model running alone at low effort. For this summarizer, that could be Claude Opus 5.5 at `low`. A two-model design is worth building only after those measurements, and only if it beats the single model's whole curve of score against spend.